Style definitions, materials sorted by category, price comparisons and direct links can all sit in one file that a renovator edits as decisions change. That file is the spreadsheet Claude creates after analyzing uploaded design inspiration images. Claude Academy's kitchen renovation example shows what it can look like: four sheets, starting with Style Guide and Material Database, followed by Three Complete Packages and ending with Investment Strategy & ROI.